**Atlas Embedding and Reranking API: Voyage AI embeddings over HTTP**

The Atlas Embedding and Reranking API serves Voyage AI embeddings to plain HTTP requests, so no SDK is needed. Its embeddings endpoint is:

```text
https://ai.mongodb.com/v1/embeddings
```

A tool such as `curl` can call it from a terminal. Model API keys created in MongoDB Atlas work with the host `ai.mongodb.com`, with one exception: a key scoped to a geography uses that geography's endpoint instead.